A podcast transcript summarizer keeps one fixed price list per model in its cost dashboard. The totals go wrong for long episodes sent to Claude Haiku 5.5 and for rush jobs sent at higher speed. Two cases change the rates when pricing a Claude API request.

On Claude Haiku 5.5, long context pricing ties the rates to each request's prompt length. The dashboard must work out that length per request, counting cache reads and cache writes, and apply the matching rates.

The rush jobs use fast mode, set with `speed: "fast"` on Claude Fable 5.2 or Claude Opus 5.5. It gives up to 2.5x higher output tokens per second at twice the standard token prices. When a response's `usage.speed` is `"fast"`, the dashboard should price that request at the fast mode rates.